A written plan file, a forced block of reasoning, a read that is capped or repeated, a suite run after each edit, a narration phrase: each of these can be counted in the transcripts of a Claude app. Their presence or absence, after removing matches that come from the prompt's own text, reveals whether the scaffold instruction asking for them is being followed. They are the artifacts of an engagement census, which precedes prompt trimming.